**`plugin_notification`: `Notification` hooks triggered by a mod**

`plugin_notification` is the type with which a user's `Notification` hooks run when a Claude Code mod's `$.ui.notify` call reaches a running session. Those hooks run even if the call answers `disabled`, or answers `no-surface` because the session lacks a terminal. They don't run for calls made before the session starts or during Claude Code's exit. The hook that made the `$.ui.notify` call is excluded, so a `classic.Notification` hook that sends a notification isn't invoked again by it.